An aquarium's exhibit guide needs standing instructions about tone and length, and the developer also wants a one-line summary of what the guide is for. She has two pieces of text and is tempted to paste both into one field.

Claude Managed Agents gives each its own place on the agent, the persisted and versioned configuration that every session references by ID. The system prompt goes in `system`, an optional top-level string. The summary goes in `description`, a separate optional string that describes the agent.

```json
{
  "name": "Exhibit guide",
  "model": "claude-opus-5-6",
  "system": "Answer visitor questions about the exhibits in two short paragraphs.",
  "description": "Visitor guide for the aquarium's exhibits."
}
```

This body goes to `POST /v1/agents` without an `agent:{}` wrapper. Only `name` and `model` are required, and a session can override `system` for that session only.